Five teams at a travel booking company share one large application, and a small change to search has to wait for everyone's release. The engineering director wants the pieces to ship separately and asks what must be understood before splitting them.

Anthropic's Code Modernization Playbook calls this architecture transformation. According to the playbook, development teams use agentic coding solutions to break monolithic applications into microservices, which can be developed, deployed and scaled independently. That independence is what the director is after.

The playbook attaches a condition: the transformation requires careful analysis of existing code to identify three things.

- service boundaries
- shared data dependencies
- transaction boundaries

Her plan therefore needs an analysis of the current code that covers all three. Claude Code is the agentic coding tool that the playbook names in its modernization use cases.